**Comparison: Zoom's meeting and webinar report endpoints**

The partner-built Zoom plugin in anthropics/knowledge-work-plugins has a REST API Reports reference that lists three endpoints tied to a single event. They differ in the kind of event and in whether the path ends in `/participants`.

| Report | Request | Identifier in path |
|---|---|---|
| Meeting Details Report | `GET /report/meetings/{meetingId}` | `meetingId` |
| Meeting Participants Report | `GET /report/meetings/{meetingId}/participants` | `meetingId` |
| Webinar Participants Report | `GET /report/webinars/{webinarId}/participants` | `webinarId` |

Meetings have two reports. The shorter path returns the Meeting Details Report, and adding `/participants` to it returns the Meeting Participants Report. For webinars the reference lists one endpoint, the Webinar Participants Report, which follows the same pattern with `webinars` and `{webinarId}` in place of `meetings` and `{meetingId}`.

Of these three, the reference gives an example response only for the Meeting Participants Report. The values in it are sample data:

```json
{
  "participants": [
    {
      "id": "user_id",
      "name": "User Name",
      "user_email": "user@example.com",
      "join_time": "2024-01-15T10:00:00Z",
      "leave_time": "2024-01-15T11:00:00Z",
      "duration": 3600
    }
  ]
}
```

The response is a `participants` array. Each entry has six fields, three about the person (`id`, `name` and `user_email`) and three about attendance (`join_time`, `leave_time` and `duration`).